**Total beginner here. I have Java 11 and an older Spring Boot project on my laptop. Is that enough to follow the Java MCP weather server quickstart, and how do I start the project?**

Java 11 is too old. The Spring AI-based Java quickstart for building a Model Context Protocol (MCP) server requires Java 17 or higher, plus Spring Boot 4.1.x or higher, so check your Spring Boot version too. To create the project, bootstrap it with the Spring Initializer at https://start.spring.io/. After that, you add the two dependencies that the weather server needs, `spring-ai-starter-mcp-server` and `spring-web`, and set the application properties.